**Q: Which claims must a Zoom Cobrowse SDK token payload include?**

Six fields are required in the JSON Web Token (JWT) payload, per the cobrowse get-started guide in the Zoom plugin for Claude (Anthropic's knowledge-work-plugins repository):

- `app_key`: your Zoom SDK Key, not the API Key
- `role_type`: `1` for a customer, `2` for an agent
- `iat`: the issue timestamp, in epoch time
- `exp`: the expiration timestamp, in epoch time
- `user_id`: a uniquely identifiable user ID
- `user_name`: the user's name, at most 80 characters

The guide's customer example contains all six:

```json
{
  "user_id": "user1_customer",
  "app_key": "YOUR_SDK_KEY",
  "role_type": 1,
  "user_name": "customer",
  "exp": 1723103759,
  "iat": 1723102859
}
```

A seventh field, `enable_byop`, is optional.